Dynamic workflows in Claude Managed Agents (beta) are programs that an agent writes to run many agents in phases, carried out by the server as a workflow run. They work whether or not the agent has a roster, and whether or not it has an advisor. A run draws on two sources of agents: those listed in `workflows.predefined_agents` and those the workflow defines for itself. The roster, `subagents.predefined_agents`, is a separate list for the agent's own delegation, and a workflow run does not use it.